**`user_id` and `user_email` on `user.*` events (Claude for Government Compliance API)**

`user_id` and `user_email` are top-level fields present on every `user.*` activity in the Claude for Government Compliance API, the read-only feed of administrative audit events. Together they identify the user the event is about. `user_id` holds the Claude for Government user ID in the `usr_` format that `actor.user_id` also uses, and `user_email` holds the address the user had when the event happened. A SIEM can use them to match events to directory entries with no extra lookup.

```json
"user_id": "usr_00000000-0000-0000-0000-000000000000",
"user_email": "person@agency.example.com"
```